**Q: We'd like a fallback when a model refuses a request, but our API provider doesn't do server-side fallbacks. Are we stuck if we're writing Go?**

No. Version 1.49.0 of the Anthropic Go SDK (anthropic-sdk-go), released 2026-06-09, added a client-side fallbacks middleware for API providers that do not support server-side fallbacks. That release also added the models `claude-mythos-5` and `claude-fable-5`, with support for server-side fallbacks on refusal. Fallbacks were extended in version 1.61.0 (2026-07-24), which expanded the client-side fallback credit token types and added a default option for server-side fallbacks. The middleware needs 1.49.0 at minimum, and the expanded credit token types need 1.61.0.